Priya leads desktop engineering at a state transportation agency and has been told to roll out Claude to 900 Windows laptops next month. Before packaging anything, she wants to know what her devices and policies must allow.

The Windows fleet checklist for Claude for Government is meant for this stage. It is written for IT administrators and desktop engineering teams, who use it to confirm device and policy requirements before they push Claude Desktop to a Windows fleet. It covers devices, the MSIX installer, application control and virtualization. Several items concern a virtual machine that Claude Desktop runs on every device, which serves Cowork (the agentic workspace in Claude Desktop) and Advanced file analysis in Chat. Once every item is in place, Priya moves on to connecting Claude Desktop to Claude for Government, the step that delivers the managed settings and the app.